Everything stored by a vineyard's irrigation planner passes through a cleanup function that trims whitespace, merges fragments and drops anything it does not recognize. The developer is now letting Claude call a weather-forecast tool and plans to run Claude's replies through that function before resending them.

That function must not touch the history sent to the Claude Messages API. A response's `content` is an array of blocks, and besides `text` it can include `thinking` and `tool_use` blocks. During tool use, those blocks must be returned in the `assistant` message exactly as they were received. Since the API is stateless by default, the resent history is how the conversation continues.

With the Python SDK, where `response` is the result of `messages.create` and `messages` is the running list of turns:

```python
messages.append({"role": "assistant", "content": response.content})
```

The cleanup function can still run on a separate copy meant for the planner's screen.